**Does a Claude user profile webhook event include the ban reason and the profile data?**

It carries IDs only, not the enforcement action (the restriction or ban) or the profile. The format looks like this:

```json
{
  "type": "event",
  "id": "whe_4f2a9c1e7b3d5a8f0e6c2b9d1a7f3e5c",
  "created_at": "2026-10-15T17:02:41Z",
  "data": {
    "type": "user_profile.enforcement_action_opened",
    "id": "uprof_011CZkZCu8hGbp5mYRQgUmz9",
    "enforcement_action_id": "enac_011CZkZEq4TnWb7xLfRgPm2v",
    "organization_id": "org_011CZkZBj9RsYd3wNcHvKq6t"
  }
}
```

The top-level `id` identifies the event, while `data.id` is the profile's ID. The action's ID is `data.enforcement_action_id`, which starts with `enac_`. The event type sits in `data.type`, and the outer `type` is `event`. To read the reason, retrieve the profile using `data.id`. Organization webhooks are in beta on the Claude API (header `webhooks-2026-10-07`), and Anthropic doesn't send user profile events because their delivery isn't live.